After signing off on its caption-style instructions, a photo agency wants its JSON settings to name that exact revision, but the developer never wrote the identifier down.

The instructions are a custom Agent Skill, and the identifier is its version ID. It is available in two places on the Claude API: the response returned when the version was created (`new_version.id` after `new_version = client.skills.versions.create(...)` in the Python SDK), and the List Skill Versions API, which covers the case where that response is gone. The ID goes in the Skill's entry under `container`:

```json
{
  "type": "custom",
  "skill_id": "skill_01AbCdEfGhIjKlMnOpQrStUv",
  "version": "skver_01AbCdEfGhIjKlMnOpQrStUv"
}
```

A Skill version ID is a string in every case. It must be quoted in JSON or YAML, including when it happens to look numeric.